**OneSignal plugin: requirements**

The OneSignal plugin for Claude Code, which onboards a developer's app onto OneSignal, has four prerequisites. The user needs a OneSignal account, which is free, and the App ID. A REST API key is also required, and it has to be set as an environment variable. The last requirement is Python 3.7 or newer.